**Why do some exported chats have no name and empty messages?**

*Our Claude Enterprise export through the Compliance API returns a few chats with a blank title. I fetched their messages and there was no text. Bug?*

Check the `deleted_at` field, because those are most likely chats a user deleted in claude.ai. That deletion removes the message content, attached files, tool-generated files, and artifacts along with the chat, apart from some documented exceptions for content that remains after a delete. The Compliance API keeps listing the chat, with `deleted_at` populated and `name` empty, and its messages come back without their content.

In your export logic, record any chat with `deleted_at` set as deleted rather than updated. It has no content left to fetch.